# Prompting notes: what a system prompt can and cannot do for progress updates

Progress updates are the short notes that supported Claude models write between tool calls. On the Messages API the prompt handles one job, and the request and the app handle the others.

**The prompt asks.** One sentence requests a note ahead of each call: "Before each tool call, say what you found and what comes next."

**The prompt doesn't guarantee.** Claude Opus 5.5 may still skip an update, or put a short remark in a text block. The app has to cope with both outcomes.

**The prompt doesn't turn on the display.** That takes `display` set to `"updates"`, the beta, and code that shows every thinking block with text. In Python:

```python
response = client.beta.messages.create(
    model="claude-opus-5-5",
    max_tokens=16000,
    thinking={"type": "adaptive", "display": "updates"},
    betas=["thinking-display-updates-2026-08-18"],
    system="Before each tool call, say what you found and what comes next.",
    tools=tools,
    messages=[
        {"role": "user", "content": question},
        {"role": "assistant", "content": first_response.content},
        {"role": "user", "content": [{
            "type": "tool_result",
            "tool_use_id": tool_use_id,
            "content": result,
        }]},
    ],
)
```

In this call `client` is `anthropic.Anthropic()`, `first_response` is Claude's earlier reply, `tool_use_id` is the ID of its tool call, and `result` is what the tool returned.

**The prompt doesn't build the history.** A note about findings follows a tool result, and the app supplies it. The three messages run in order: the question, the first reply returned whole with its `tool_use` block and any thinking blocks, and the `tool_result` that names the call.

**The prompt shouldn't route code through updates.** When people need exact text partway through, give Claude a custom tool that sends a message.